An Anthropic MCP tunnel goes Active once its CA certificate, `ca.crt`, has been uploaded in the Claude Console. That upload is one of two Console tasks that only the user can do; the other, earlier one is creating the tunnel and copying its domain. The token never enters the chat: it lives in a `.env` file that is locked down and gitignored. This division of work belongs to the mcp-tunnels plugin's `/create-docker-mcp-tunnel` flow.